**Comparing Optilogic's Capabilities for Uncertainty**

Optilogic's Claude Marketplace listing describes four capabilities that bear on uncertainty in a supply chain. Each one answers a different question, and the descriptions below are Optilogic's own claims.

| Capability | What it works on | What the listing says it covers |
|---|---|---|
| Risk scoring | The network | Single-source dependencies; demand, facility and supplier concentration; geographic exposure; capacity; transport-time risk |
| Stress-testing | A plan | Real-world variability such as demand swings, delayed lead times and capacity shocks |
| Safety stock placement | The full network | Where to place safety stock, and the cost of hitting a given service level |
| Scenario comparison | Multiple scenarios | Sensitivity analysis at scale, with output and critical insights generated automatically |

Risk scoring and stress-testing differ in their object. A risk score rates the network so that users know where to focus before a disruption happens. A stress test takes a particular plan and checks it against variable conditions, for instance lead times that run late.

Safety stock is buffer inventory held against variation in demand or supply. Optilogic says it can position that stock across the whole network and show the user what a chosen service level costs to reach.

Scenario comparison extends the work to many cases at once. The listing adds that Optilogic can turn the outputs of optimization models into decision-ready formats for three audiences: planners, finance and executives.